# Code review: `gateway.yaml` behind an internal load balancer

This review covers a configuration for Claude apps gateway, which signs in Claude Code users and forwards model requests to Google Cloud's Agent Platform. The gateway runs on Cloud Run behind an internal Application Load Balancer.

Submitted excerpt:

```yaml
listen:
  host: 0.0.0.0
  port: 8080
  trusted_proxies: [169.254.0.0/16]

upstreams:
  - provider: vertex
    region: <your-region>
    project_id: <your-project>
    auth: {}
```

**Blocking: `public_url` is missing.** The host `0.0.0.0` is a non-loopback bind, and every such bind requires `public_url`, the external `https://` origin. Forwarded headers cannot stand in for it. The gateway derives the identity provider `redirect_uri` and its discovery document from `public_url` alone and never consults `X-Forwarded-*` headers for them.

**Blocking: `trusted_proxies` is incomplete.** The list must contain the front end's source ranges and, for a load balancer or Ingress, the front end's own IP address. `X-Forwarded-For` is honored only when the TCP peer appears in the list, after which the gateway walks the chain past trusted hops to reach the developer's IP. Audit events record that IP, and per-IP sign-in rate limits are based on it. The single range `169.254.0.0/16` suits Cloud Run reached directly, with no load balancer.

**Approved: `auth: {}`.** The empty value is intentional. It tells the gateway to authenticate with Application Default Credentials from the runtime service account.

**Question: which `region`?** Choose `global`, or confirm that the chosen region offers each model the developers use.

Requested `listen` block:

```yaml
listen:
  host: 0.0.0.0
  port: 8080
  public_url: https://claude-gateway.internal.example.com
  trusted_proxies: [169.254.0.0/16, <your-proxy-only-subnet-cidr>, <your-load-balancer-ip>]
```